The kiosk in a small maritime museum sits untouched for long stretches. When a visitor finally asks about an exhibit, the first answer lags, while follow-up questions come back faster. The kiosk sends a long collection guide to the Claude API with prompt caching already in place.

A slow first request after a quiet spell points to three prompt caching levers: pre-warming the cache, choosing a longer cache duration, and sending keep-alives. Any of them can be tried on the kiosk, but all three are billed, so the developer weighs the added spend against the seconds saved.

Two conditions make these levers pointless. A workload with steady traffic gains nothing from them, so the museum's constantly busy ticketing chat is left alone. A short prefix gains nothing either, so the options only deserve a test because the collection guide is long.